**`stack/openshell-settings.sh` and the gateway's settings**

`stack/openshell-settings.sh` is the script in the openshell-policy reference (anthropics/claude-quickstarts) that sets the NVIDIA OpenShell gateway's own settings. Two of them matter for review: a gateway-wide policy, or `proposal_approval_mode=auto`, would bypass the reviewer that approves, narrows or rejects an agent's proposals for more network access. After the script has run, nothing in openshell-policy re-checks these settings.